Segments, the groups of users that a survey can target as a whole, are covered in Claude by five tools: `archive_segment`, `create_segment`, `get_segment`, `get_segment_members` and `list_segments`. Organizations are covered by two more, `list_organizations` and `create_organization`. Together these seven tools form part of the august Digital Twins connector, which works with models of users trained on a company's own data.